When a task might need both a weather lookup and a news lookup, both capabilities can be offered to Claude Sonnet 5.5 in the same Claude API call. Every definition goes into one Python list. A Claude Cookbook example on extended thinking builds such a list from `weather` (one required string argument, `location`) and `news` (one required string argument, `topic`). The Anthropic Python SDK receives the list through `tools=tools`:

```python
# tools: list holding the weather and news definitions
# full_conversation: list of messages so far
response = client.messages.create(
    model="claude-sonnet-5-5",
    max_tokens=16000,
    thinking={"type": "adaptive", "display": "summarized"},
    output_config={"effort": "xhigh"},
    tools=tools,
    messages=full_conversation,
)
```